Mei builds an activity timeline for a translation agency's agent on the Claude TypeScript Agent SDK. The timeline files every timed resume under the heading of the agent's repeating `/loop` work, and project managers notice entries that have nothing to do with a loop.

These timed resumes are wakeups handled by the `ScheduleWakeup` tool, whose output can include an optional boolean, `outsideLoop`. When it is true, the call set or cancelled a wakeup that isn't part of a `/loop`.

```typescript
function isStandalone(out: { outsideLoop?: boolean }) {
  return out.outsideLoop === true;
}
```

Mei can move those entries to a separate heading, whether the call scheduled a wakeup or cancelled one. The field requires Claude Code v2.1.354 or later. The SDK version tracks its bundled Claude Code version, so she needs an SDK release with the same patch number or later.